Mei's nightly import crashed when a column she had declared as a required integer received an empty value. She builds usage reports for a hospital supplier on Claude Enterprise, using List User Activity (`GET /v1/organizations/analytics/users`, `read:analytics` scope).

The failing data came from `chat_cowork_unified_metrics.sessions`, which holds Cowork activity recorded with Chat and Cowork unified (Cowork's features inside claude.ai chat) turned on. Six of its fields are always numbers: `action_count`, `artifacts_created_count`, `connectors_used_count`, `dispatch_turn_count`, `message_count` and `skills_used_count`. The rest may be null. These are `plugins_used_count`; the distinct counts `distinct_connectors_used_count`, `distinct_plugins_used_count`, `distinct_session_count` and `distinct_skills_used_count`; and the file-edit counts `edit_tool_count`, `file_edit_count`, `multi_edit_tool_count`, `notebook_edit_tool_count`, `write_tool_count` and `sessions_with_file_edits_count`. Mei should declare that second group nullable.